**I patched the config by hand during an incident and it worked. My worry is that automation could wipe it out. Is that a real risk according to Anthropic's On-Call Kit?**

Yes. The deploy-rollout triage reference in the On-Call Kit (anthropics/oncall-kit) warns: "Automation will re-apply its template over your manual fix." Where deployment automation manages the config from a template, a hand-applied change buys time only until the next apply. The reference says that manual mitigation buys time and that only the template version is real, so the durable fix has to land in the template. It lists config that "reverted itself," where a manual fix vanished within hours, as a symptom of this incident class. If that happens, its first checks say to look at template apply events around the time the fix disappeared.